**Fastest and most complex options for the Zoom Video SDK on Windows**

Top performance for a Zoom Video SDK app on Windows goes to native Win32, which earns a "Best" rating at medium complexity. WinForms matches that medium complexity but scores "Good" on performance. WPF also scores "Good", with the note that it involves an extra conversion, and it alone is rated "Higher" in complexity. The judgment comes from the partner-built Zoom plugin's UI Integration Guide for Zoom Video SDK Windows.